**Is a gap between `workflow_run.created` and `workflow_run.status_running` a sign that something broke?**

Not by itself. In Claude Managed Agents (beta), with dynamic workflows turned on for the session's agent, `workflow_run.status_running` is sent when the run starts, and the start can come a while after creation. It also isn't always the next status: a run that is idle from the start might get `workflow_run.status_idle` first.

Two more behaviors affect your state tracking. The event is sent again when a run resumes after being paused at the session's budget, so one `workflow_run_id` can produce it more than once. When a run resumes after an interrupt, the event might not be sent at all.